Monitoring test execution, browsing scenarios, reaching reusable test steps and managing projects are the features claimed for one Model Context Protocol (MCP) server in the Claude plugin marketplace. Its listing adds comprehensive error handling and type safety to that description. The server in question is Cucumber Studio MCP, which gives language models access to Cucumber Studio's testing platform.